**A user can't find their own seat level**

Devon, a copywriter, hit his usage limit before his deskmate did. He has clicked through every menu in Claude looking for something that says which level of access he has, and he has found nothing.

There is nothing for him to find. His employer is on a legacy seat-based Claude Enterprise plan, where each member holds a Standard seat or a Premium seat, and Premium carries higher usage limits. On these plans, seat types are visible only to Admins and above, who read them in the Tier column in Organization settings > Members. Other users can't see their own seat type anywhere in Claude.

Devon's route is to ask an Owner or Admin in his organization, who can look up his name and tell him whether his seat is Standard or Premium.